The FullEnrich plugin, according to its listing in the Claude marketplace, supports three steps of work with contact data. Users find prospects, enrich them with verified emails and phone numbers, and export the results. The listing calls the enrichment method waterfall enrichment and says that it draws on 25+ data providers. CSV and JSON are the export formats it names.